# Four mistaken assumptions about scheduled agent runs

Developers who set up a scheduled deployment in Claude Managed Agents (beta, header `managed-agents-2026-04-01`) are handing session starts to a cron schedule. These four beliefs about it are wrong.

**"The budget is a total for the deployment."** The optional `budget` object, accepted on create or update and shaped like a session budget, is copied onto each session the deployment starts. It limits every run on its own and does not add up across runs. The amount is in cents, so a cap of `"2000"` permits about $20 USD on Monday's run, and about $20 again on Tuesday's.

**"Scheduled sessions follow special budget rules."** They act like any other budgeted session. When a session's own list cost reaches the cap, it pauses with `budget_reached`.

**"A run record tells me how the agent's work went."** A deployment run record is created for each trigger attempt and tracks success or failure independent of the session lifecycle. Success means the record carries a `session_id`. Failure, caused for example by an archived environment or by rate-limited session creation, leaves `session_id` as `null` and fills in `error`. What the session does after starting is visible in its session events, which arrive through the event stream or webhooks.

**"I have to poll to learn whether last night's trigger worked."** Webhook events cover this. Deployment events report lifecycle changes to the deployment, and Deployment run events report the outcome of each scheduled run.

Put together, one nightly job can have a successful run record and a session paused at its cap on the same night. The first fact shows up in the run outcome, and the second belongs to the session.